After an automated assistant has run for hours, a senior reviewer has to read what it produced, and she finds the later output much harder to follow than the early part. Jane Street, a global trading firm, noticed the same pattern and reported a difference with Claude Fable 5.1. In Anthropic's case study, Craig Falls, Jane Street's Head of Quantitative Research, said: "While prior models became hard to follow the longer they worked, Fable 5.1 remains readable over long, multi-step tasks." His observation contrasts two behaviors: earlier models lost clarity as their work went on, whereas Fable 5.1 stayed readable. The case study separately notes that Jane Street's researchers supervise teams of agents.